If the Claude Code CLI showed an email mismatch error because PingOne or PingFederate sent different emails for SCIM provisioning and single sign-on, the person should authenticate again after the fix and check that the resulting email is the one on their provisioned seat. For a Console organization the command is:

```
claude auth login --console --sso
```

Otherwise, as on an Enterprise plan, run:

```
claude auth login --sso
```